**Declaring macOS and Windows support for a Claude Desktop extension**

Claude Desktop is available on macOS and on Windows, so a desktop extension packaged as an MCP Bundle (MCPB) should be tested on both, including by a developer who mostly works on just one. The platform identifiers are `darwin` for macOS and `win32` for Windows. To state which platforms the bundle supports, the developer specifies them in `manifest.json`, in the section named `compatibility`.